**Q: We run Infor M3, and a friend at a NetSuite shop warned me about negative order quantities. Am I right that our rows won't trip that check in Claude for Manufacturing?**

You're right. The join-keys reference for the data-consolidate skill in Claude for Manufacturing says the two ERP systems sign these lines differently. NetSuite writes sales order and item fulfilment line quantities as negative numbers, which represents stock leaving. Infor M3 writes the same quantities as positive numbers. The `sign_convention` integrity flag fires when every line of a record type from one source is negative, so Infor M3 rows never raise it. Your friend's NetSuite rows are the case it describes: the skill stores the absolute value in `qty` and keeps the signed value in `qty_verbatim`.